The initiating-coverage skill in Anthropic's financial-services repository is meant for first-time comprehensive coverage of a company, at institutional quality (JPMorgan/Goldman/Morgan Stanley level). It lists six success criteria for an initiation report workflow: complete all 5 tasks in order, pass all input verifications, meet all quality standards, produce all required deliverables, have numbers that cross-check between outputs, and finish with a report that is publication-ready.